A freelance consultant is new to Anthropic's Terraform provider, which is in public beta. Her client asked for somewhere to keep per-user preferences for an agent on Amazon Bedrock, and she wants the shortest configuration that will do the job.

A memory store, the named container for agent memories, is declared with one `resource` block. The block's type is `anthropic_beta_bedrock_memory_store`, followed by a label she chooses. Inside go `name`, which is required, and `description`, which is optional. The provider's reference example looks like this:

```terraform
resource "anthropic_beta_bedrock_memory_store" "example_beta_bedrock_memory_store" {
  name        = "User Preferences"
  description = "Per-user preferences and project context."
}
```

She could drop the `description` line and the block would still be valid. The other optional arguments (`backend`, `betas`, `deletion_protection` and `metadata`) can also be left out, and this example sets none of them.